**`com.anthropic.models.beta` packages affected by the Java enum removal**

`com.anthropic.models.beta` holds nearly all the classes whose one-value `type` enum was removed in Claude Java SDK v3, the version for API version `2026-10-21`. The packages are `agents`, `deploymentruns`, `deployments`, `dreams`, `environments`, `memorystores`, `sessions`, `userprofiles`, and `vaults`. A typical removal is the nested class `BetaManagedAgentsTextBlock.Type`, which had the single member `TEXT`. The affected classes have no `type()` method now. Read the field with `_type()`, which returns a `com.anthropic.core.JsonValue`.